`report_findings` is a tool given to subagents in Anthropic's example of an orchestration mode, a Claude API session switch that fans substantive work out to parallel subagents by default. It makes their results come back as structured JSON and not as prose. The example's bash tool is `bash_20250124`, which is defined by Anthropic and run locally.